`APIRequest`, `APIResponse` and `CallNext` are the types, imported from `anthropic`, that describe a middleware function in the Anthropic Python SDK. The request exposes `method` and `url`, `call_next(request)` forwards it, and the response exposes `status_code`. The function returns the response and is registered through the `middleware` argument of `Anthropic`.

```python
from typing import Any

from anthropic import Anthropic, APIRequest, APIResponse, CallNext


def logging_middleware(request: APIRequest, call_next: CallNext) -> APIResponse[Any]:
    print(f"-> {request.method} {request.url}")
    response = call_next(request)
    print(f"<- {response.status_code}")
    return response


client = Anthropic(middleware=[logging_middleware])
```